**A goal pairing customer experience with funding**

An extraordinary experience for customers, combined with returns that more than cover the next round of building, is the guiding goal set for the digital asset management company Canto. Its CEO, Wain Kellum, sees the means as an operating model in which AI agents, at Canto built on Claude, do much of the work. Speaking to Anthropic in a "Voice of the CEO" interview, he labeled this combination the company's "north star."